Two colleagues at a publishing house disagree. Amara, who writes the server for their manuscript database, wants to skip the endpoint that tells callers what the server supports. Jonas, who writes the client, assumes he has to call such an endpoint before doing anything else.

Under the Model Context Protocol (MCP), version `2026-07-28`, both are mistaken. The method is `server/discover`, and every MCP server must implement it, so Amara cannot leave it out. It returns the server's identity, capabilities and supported protocol versions in a single request.

For clients, calling it is optional. Every request carries the same `_meta` fields, including the protocol version and client capabilities, so Jonas may send `tools/list` or any other request directly and handle a version error if one comes back. He can still call `server/discover` first as a convenient way to learn what the server supports.